A podcast network wants to license a Claude-based show-notes generator, and its procurement checklist has one firm line: any encryption key covering its traffic must be one the network can switch off itself. The developer wonders whether that changes the setup on Claude Platform.

It does. Under Enterprise Frontier Safeguards (EFS), a customer can hold its own bucket and key, and two situations call for it: the customer needs to keep safety data in its own cloud account, or the customer needs to be able to revoke its key. The network falls under the second.

There is a trade-off to check first. A customer holding the bucket can read Transcripts (readable copies of prompts and responses) and Safety Cases, which show part of the developer's prompt text. A developer who needs to keep its prompts from the customer should hold the bucket itself.